# The onboarding skill as the foundation of Claude for Manufacturing

Claude for Manufacturing is a plugin in Anthropic's GitHub repository anthropics/claude-plugins-official, published as a reference implementation that is not actively maintained. Its `onboarding` skill sets the plugin up for one plant. The skill does not belong to any chain of skills. It describes itself as the utility that every chain depends on, because the configuration it captures stops the other skills from hard-coding assumptions or asking the same questions on every run. Its metric is adoption and setup quality, and it has no plant metric.

The skill produces six outputs:

1. the `## Plant context` memory block;
2. the config profile page;
3. the setup summary;
4. the time configuration report;
5. the gaps list, which names every missing item, the skills it affects and how each one degrades;
6. the connector options table.

Of these, the `## Plant context` memory block is the authoritative configuration. Every skill in the plugin reads it by matching its heading, and its schema is kept in `reference/config-profile.md`.

One delivery rule covers all the documents. The skill tells Claude to print each one in the reply, in full. A saved copy is permitted as well, in Word or Excel and never as `.txt`, but a file may not replace the reply. The skill's reasoning is that the person reads the reply, where every delimited block and outbound check lives, so "a document only on disk has been neither seen nor checked."